# Decision Guide: Picking a Tone for the Situation

This guide follows the brand-review skill (`/brand-review`) in Anthropic's Marketing plugin. The skill treats brand voice as the constant and tone as the variable: tone is the emotional inflection laid over the voice, and it changes with context while the voice does not.

Identify what the message is about, then use the tone that the skill recommends for it.

- **Are you launching a product?** Write in an excited, confident, forward-looking tone.
- **Has there been an incident or outage?** Be transparent, empathetic and accountable.
- **Is it a customer success story?** Make it celebratory and specific, and give the customer the credit.
- **Is the piece thought leadership?** Aim for authoritative, nuanced and evidence-based.
- **Is the reader being onboarded?** Be welcoming, encouraging and clear.
- **Are you delivering bad news, such as a price increase or a deprecation?** Stay honest, respectful and solution-oriented.
- **Are you comparing yourself with competitors?** Be confident but fair, rely on facts and do not disparage.

One rule governs all seven choices. Under the skill's tone adaptation rule, the voice attributes, meaning the qualities that define how the brand communicates, remain fixed, and tone only dials them up or down. The skill illustrates this with a brand that is "bold and warm". For a product launch, that brand turns up its boldness. When responding to an incident, it turns up its warmth. Neither attribute disappears in either message, and only the balance between the two shifts.